**Q: I set "How should Claude work in channels with guests" to Channel only, but Claude Tag is totally silent in our Slack Connect channel. No error, nothing. What did I miss?**

That setting turns Claude Tag on in Slack Connect channels (channels your Slack workspace shares with another company), but other settings can still block it without posting any notice. Check these three:

- The **Enable Claude Tag** switch that covers the channel is off.
- The **Claude Tag version** for the scope covering the channel is **Legacy (disabled)**. To move a channel off Legacy, set the version to **New** on the **Advanced** tab of the channel's page.
- The channel's name matches one of your **Blocked channel patterns**. Some Enterprise Grid setups are an exception to this rule.

Any one of these keeps Claude from answering.